Chefs at a restaurant group message a menu-costing assistant during prep, while a background agent loop reconciles supplier prices unattended. Both run Claude Sonnet 5.5 on one API key. After repairing how the chat carries its history, the developer is ready to declare the whole system fixed.

A shared key does not make a shared harness. For preserved thinking, which requires replayed `thinking` blocks to match the `system` prompt, `tools` and messages that produced them, an interactive chat path and a background agent loop are distinct traffic classes. A clean result on one says nothing about the other.

The developer notes both classes when setting the migration's scope, then runs everything per class: the break profile (how many conversations break, and at which turn), the fixes, and each later validation. The background loop still needs its own baseline and its own repairs.